The legal-response skill in Anthropic's legal plugin handles requests from business teams for a non-disclosure agreement (NDA), and it names four NDA-specific triggers that call for escalation in place of a templated reply. They are: the counterparty is a competitor; the NDA involves government classified information; the business context suggests the NDA is for a potential M&A transaction; or the request involves unusual subject matter, such as AI training data or biometric data.